**Q: I'm building a gas-and-fees rollup in TRES Finance. I figured I'd set `fees: ONLY` and also `subtxType: GAS` to be thorough. Good idea?**

No, leave `subtxType: GAS` off. A TRES Finance rollup rule's `fees` setting has three values: `EXCLUDE` drops GAS/FEE sub-transactions, `ONLY` keeps only GAS/FEE, and `INCLUDE` keeps all.

Since `fees: ONLY` already selects both GAS and FEE, a gas/fee rollup needs `fees: ONLY` alone. The tres-rollup-review skill in the TRES Finance plugin for Claude Code lists the combination you describe as a gotcha. Adding `subtxType: GAS` on top is redundant, and it also narrows the rule to GAS, so the FEE sub-transactions you wanted are dropped.